Ben plans to paste a polished description, written and owned by an outside agency, into the listing for his Model Context Protocol (MCP) server. He figures that he can take the rights back later if the agency complains.

The Terms of Service of the official MCP Registry (currently in preview) leave no such way back. Submitted server metadata and other Registry Data are dedicated to the public domain under CC0 1.0 Universal, and the dedication is perpetual, irrevocable and worldwide. The submitter also waives any moral rights in the contribution to the fullest extent permitted by law.

By submitting, Ben agrees that he has the legal right to make the dedication: he owns the copyright or has the owners' permission. He needs the agency's permission first, or a description that he owns.